**Starting a tool before Claude's streamed response ends**

*Question:* I always check the stop reason before running any tool, which means waiting for the full response. With streaming on the Claude API, is there ever a reason to start earlier?

**Answer:** There is one, for independent, read-only tools. In a streamed response, each tool call closes with its own `content_block_stop` event. Your agent loop can launch the tool when that event arrives, so the tool runs while the rest of the response is still streaming. Your habit is the normal rule, and this is a deliberate exception to it. Because the tool starts before the stop reason is known, the technique is limited to read-only tools. Validate the input against the tool's schema first, and discard the result unless the response ends with `tool_use`.